One hour (3,600 seconds) is the default life of a Claude API access token obtained by exchanging a JWT through Workload Identity Federation. The duration can be as short as a minute (60 seconds) or as long as a day (86,400 seconds). It is configured on the federation rule that mints the token, in the field named `token_lifetime_seconds`.